Garner Health's standardized software development lifecycle runs in Claude Code as a plugin of standardized skills, according to Anthropic's August 7, 2026 article "Running auto mode in production." The healthcare technology company built the lifecycle for its entire engineering organization. Evan Magnussen, Garner's platform engineering manager, said it is "really only possible because of auto mode," the Claude Code setting in which a classifier evaluates each action and blocks ones that look potentially harmful instead of asking the user to approve every command.